**I've got a quest in my RPG Maker MZ game that never advances, and the switch behind it is used all over the place. Am I right that Living World Kit Lite can follow it across the entire game?**

You are. The `/trace` command in oasis-b's Living World Kit Lite for RPG Maker plugin for Claude follows one element through the whole RPG Maker game and finds why something does not happen. Four kinds of element can be traced: a switch, a variable, an item or a quest. For a stalled quest, you could therefore trace either the quest itself or the switch behind it.